# Decision Guide: Which Hosting Pattern for a Claude Agent SDK Workload?

A session pattern describes how long a container lives relative to the sessions it serves. Answer these questions about your agent.

**Does work arrive continuously?** Choose long-running sessions. Persistent containers, frequently with several SDK processes each, suit agents that take autonomous action, serve content, or process heavy message streams. Typical cases are a mail-triage agent that also replies, a site builder that exposes per-user editable sites on container ports, and a bot handling steady Slack traffic.

**Does one conversation stretch over many visits with silence between them?** Choose hybrid sessions. Ephemeral containers hydrate from a `SessionStore` (the adapter that persists transcripts), save updates to it, stop during idle periods, and restart on the user's return. Intermittent project-manager check-ins, research paused and resumed across hours, and support agents carrying ticket history belong here.

**Must several agents cooperate closely?** Choose a multi-agent container, in which multiple SDK subprocesses share one container, as in a simulation whose agents interact in a common environment. Two precautions apply: a separate working directory for each agent, so that files are not overwritten, and isolated settings loading, so that one agent's `CLAUDE.md` does not leak to another.

**Is each job a one-off?** Choose ephemeral sessions, with one container per task that is destroyed on completion.

## Matching the sandbox provider

Cold-start latency is the time from creating a sandbox until it can accept its first request. Providers bill per second, per request, or at a flat hourly rate.

| Pattern | Cold start | Billing that suits it |
| - | - | - |
| Ephemeral | Needs to be sub-second | Per-second, for bursty workloads |
| Long-running | Tolerates more | Hourly |